**I'm pretty new to streaming with the Claude API. My Python loop gets a pile of events, and I can't work out whether Claude is starting its reasoning or its actual answer. Where does it tell me?**

It tells you in the `content_block_start` event. A Claude response is made of content blocks, and this event signals that a new one is beginning. Read `event.content_block.type` to learn the kind: `thinking` for reasoning, `redacted_thinking` for a redacted thinking block, or `text` for the answer. Save that value. The Claude Cookbook's streaming example for Claude Sonnet 5.5, written with the Anthropic Python SDK, keeps it in `current_block_type` so that it knows which block has finished when `content_block_stop` arrives. Here, `stream` is the object opened by `client.messages.stream(...)`:

```python
current_block_type = None
for event in stream:
    if event.type == "content_block_start":
        current_block_type = event.content_block.type
        print(f"\n--- Starting {current_block_type} block ---")
    elif event.type == "content_block_stop":
        print(f"--- Finished {current_block_type} block ---\n")
        current_block_type = None
```